A service account with no explicit default-workspace membership still shows a default-workspace entry when the Claude API lists its workspaces. That entry comes before all others, at the top of the first page, and it represents an implicit membership. The way to recognize it is the `implicit` field, which is set to `true`. This behavior belongs to the beta List Workspaces For Service Account endpoint, `GET /v1/organizations/service_accounts/{service_account_id}/workspaces`, and it holds only while the service account is active.